"May I open this file? May I run the tests?" The coding assistant in a home-automation scripting tool pauses for approval at every step, and a simple change takes a dozen replies from the user. The vendor wants better results and fewer tokens from Claude Sonnet 5.

Coding agents come in two shapes. Autonomous, asynchronous agents work from a single user turn, while interactive, synchronous agents involve multiple user turns, and token usage and behavior can differ between the two. To maximize both performance and token efficiency in a coding product on Claude Sonnet 5, add autonomous features such as an auto mode and reduce the number of human interactions required. Use `xhigh` or `high` effort as well.

The vendor can build an auto mode that carries a script change through without constant approvals. With fewer check-ins, the first human turn should specify the task, intent, and relevant constraints.